**Q: New to the Team plan here. Does each teammate have to go and claim their own API credit?**

No, a single claim covers everybody. On a Team plan, the monthly API credits for the Claude Platform are pooled: each Standard seat contributes $20 and each Premium seat $100 to one shared balance. One Owner or Primary Owner links a Claude Console organization, and the pooled credit goes there.

The pool tops out at $500 a month regardless of team size. A team with six Premium seats, for instance, would add up to $600 but receives $500. The owner can't change the linked organization themselves afterward (that takes contacting support), so they should pick the one the team plans to build in.